**Checking an MCP server connection before getting an API key**

A developer can confirm that a Model Context Protocol (MCP) server works with the TypeScript client from the "Build an MCP client" tutorial before having any Anthropic credentials. The client starts the server, connects and shows the tool list, which is enough to verify the connection. No chat session with Claude opens in that case. The program reports the missing key, offers this command and quits:

```bash
export ANTHROPIC_API_KEY=your-api-key-here
```

Querying the listed tools through Claude becomes possible once `ANTHROPIC_API_KEY` is set.